Autocomplete shows no rate-limit error type, and no not-found type either. A developer writing a Go microservice that tags job postings for a recruiting board had expected the Claude API client to offer one error type per HTTP status, as her Java service does.

The Go SDK takes a different approach: all non-2xx responses are returned as one type, `*anthropic.Error`. A 404 and a 429 have the same Go type, so matching on type alone cannot distinguish them. The code unwraps the error with the standard library's `errors.As` and reads the `StatusCode` field:

```go
var apierr *anthropic.Error
if errors.As(err, &apierr) {
    if apierr.StatusCode == 404 {
        // bad model ID / resource
    }
}
```

The catch chains of per-status classes used in Python, TypeScript, Ruby, Java, C# and PHP have no Go counterpart. Transport-level errors are not `*anthropic.Error` values and make `errors.As` return false.